**Q: MCP server, protocol `2026-07-28`. Where do I list supported extensions?**

In the `server/discover` response, under `result.capabilities.extensions`. That placement holds for Model Context Protocol version `2026-07-28` and later. Each key is an extension identifier, and each value is the settings object for that extension, with `{}` meaning no settings.

```json
{
  "jsonrpc": "2.0",
  "id": 1,
  "result": {
    "resultType": "complete",
    "supportedVersions": ["2026-07-28"],
    "capabilities": {
      "tools": {},
      "extensions": {
        "io.modelcontextprotocol/ui": {}
      }
    },
    "_meta": {
      "io.modelcontextprotocol/serverInfo": {
        "name": "ExampleServer",
        "version": "1.0.0"
      }
    },
    "ttlMs": 3600000,
    "cacheScope": "public"
  }
}
```

Besides `capabilities`, this example result carries `resultType`, `supportedVersions`, `ttlMs`, `cacheScope` and the server's name and version in `_meta["io.modelcontextprotocol/serverInfo"]`. On `2025-11-25` and earlier, a server uses the `initialize` response instead.